# Code Review: An Expense Orchestrator on the Claude Agent SDK (Python)

This change replaces `handoffs=[...]` from the OpenAI Agents SDK with subagents. In the code, `policy_server` is an in-process MCP server that offers a `check_policy` tool, `CLAUDE_MODEL` holds the model name, and `approver` is a second subagent built the same way as `escalator`.

```python
from claude_agent_sdk import AgentDefinition

escalator = AgentDefinition(
    description="Escalates over-limit expenses to a manager. Use when the submitted amount exceeds the policy limit for its category.",
    prompt="You escalate over-limit expenses. Draft a one-line note to the manager: include the amount, the category, and how far over the limit it is.",
    tools=["mcp__expense__check_policy"],
)

triage_options = ClaudeAgentOptions(
    model=CLAUDE_MODEL,
    system_prompt="Route each expense to the appropriate subagent. Delegate to approver if under limit, escalator if over.",
    mcp_servers={"expense": policy_server},
    allowed_tools=["Agent", "mcp__expense__check_policy"],
    agents={"approver": approver, "escalator": escalator},
    setting_sources=[],
    permission_mode="default",
)
```

**Subagent definition.** The three arguments each do their own job. `description` states the purpose and the condition for use, `prompt` carries the instructions, and `tools` lists what the subagent can call.

**Registration.** Each former handoff target became an `AgentDefinition` and is passed under a name in the `agents` dictionary, which is the migration path for handoffs.

**Allowed tools.** `"Agent"` appears next to the MCP tool in `allowed_tools`. That entry belongs there because the orchestrator, the main agent that routes work, delegates through the `Agent` tool.

**Tool naming.** The server is registered under the key `expense`, so its `check_policy` tool is written `mcp__expense__check_policy`. The author used that same string in `allowed_tools` and in the subagent's `tools` list, which is correct.

**Where the subagents live.** One reviewer asked about `.claude/agents/*.md` files. Those are the filesystem-based way to define subagents for interactive Claude Code CLI workflows. This application ships as code, so the programmatic `agents=` parameter fits better, since it brings no filesystem dependency.

Approved.